**Q: I signed in to Claude Desktop at work with my Google account. How do I sign out?**

If your organization runs Claude Desktop on 3P with Google Cloud's Agent Platform (formerly Vertex AI) and uses in-app Google sign-in, you can sign out from your Google Account. Open the third-party connections page at https://myaccount.google.com/connections and revoke the app there. Claude Desktop detects that its token was revoked and shows a **Sign in again** prompt. Clicking that prompt reopens the Google consent flow in your browser when you want to sign back in.